**Q: How long-lived can tokens from our external identity provider be before Anthropic's token exchange objects? I've configured federation elsewhere and every vendor counts this differently.**

The limit is held per issuer, and you can read it from `max_jwt_lifetime_seconds` on the Anthropic Terraform provider's `anthropic_federation_issuer` data source. This Number is the maximum allowed spread between an assertion's `iat` claim (issued-at time) and its `exp` claim (expiry time). Its value ranges from 1 to 176400 seconds, which is up to 49 hours.

Assertions from the issuer must carry both `iat` and `exp`. One that is missing `iat` is rejected, so confirm that your identity provider includes that claim in its JSON Web Tokens.